A forward-compatible handler for the Claude Compliance API Activity Feed follows two rules. It passes through values of `type` (the activity type) and `actor.type` (the kind of performer) that it does not recognize, and it ignores fields it does not expect. Built this way, the integration keeps working when new activity types ship.